How does an uploaded file become available from the start of a Managed Agents session? It is declared as one of the session's resources in the creation request. Java code using the Anthropic SDK builds that request with `SessionCreateParams`, passes it to the beta method `client.beta().sessions().create(...)`, and names the file through `.addResource(...)`. Here `file` is the result of an earlier upload, mounted at `/data.csv`:

```java
var fileResource = BetaManagedAgentsFileResourceParams.builder()
    .fileId(file.id())
    .mountPath("/data.csv")
    .build();

var session = client.beta().sessions().create(SessionCreateParams.builder()
    .agent(agent.id())
    .environmentId(environment.id())
    .asyncTools(BetaManagedAgentsSessionAsyncToolsEnabledParams.builder().build())
    .addResource(fileResource)
    .build());
```